The Granola plugin for Claude includes five folder tools in the tool list on its Claude Marketplace page:

```
list_meeting_folders
create_folder
update_folder
add_note_to_folder
remove_note_from_folder
```

Granola is an AI notepad for meetings, and the listing mentions browsing Granola folders as one of the things a user can do through Claude. As the names show, the set covers listing, creating and updating folders as well as adding and removing notes.